Five vendor PDFs sit in a user's Downloads folder, and the user wants them read, compared on price and SLAs (service-level agreements), and turned into a spreadsheet that holds the result. Anthropic's Claude product matrix, which shows when to use Chat, Claude Code or Cowork, gives this request as its example task for Claude Cowork.